**Q: I finished experimenting with memory in Claude Managed Agents. Do I just call delete on everything?**

Not on everything. The Claude Cookbook memory guide of April 24, 2026 archived sessions, agents and environments, and deleted memory stores. It first waited for each session to be idle, using `wait_for_idle_status`, a helper that the notebook imports from its `utilities` module. In the Anthropic Python SDK, for one session:

```python
wait_for_idle_status(client, session.id)
client.beta.sessions.archive(session.id)
client.beta.memory_stores.delete(store.id)
client.beta.agents.archive(agent.id)
client.beta.environments.archive(environment.id)
```

With several sessions, wait for and archive each one. A shared store, such as one named `catalog`, needs its own `client.beta.memory_stores.delete(catalog.id)` call. Run any code that writes to a store before deleting it. These methods are part of the Claude Managed Agents public beta and may change.